**Q: My unattended Claude Code job exits saying the cloud gateway no longer accepts the session. There's no prompt to type `/login` into, so how do I recover?**

Sign in from an interactive session first. When the Claude apps gateway you signed in through no longer accepts the saved session, Claude Code exits with this message in a non-interactive run, in a background or other unattended session, or in any `claude` subcommand other than `claude auth`:

```text
Cloud gateway <url> no longer accepts this session. Start `claude` and sign in again with /login.
```

To recover, start `claude` in the same environment where the job runs, run `/login` and complete the sign-in, then rerun your original command.